**A conversation about a high-effort run record**

Two engineers are building a report for long jobs that run on the Claude Agent SDK for TypeScript.

**Priya:** I want these jobs at the `'max'` effort level, but my `applyFlagSettings` call fails to type-check with this argument:

```ts
{ effortLevel: 'max' }
```

**Tom:** Your SDK is probably older than 0.3.214. That release added `'max'` to the TypeScript type for `applyFlagSettings({effortLevel})`. The runtime supported the value before then, so only the declaration was behind.

**Priya:** After upgrading, how do I put assistant replies on a timeline?

**Tom:** Read `SDKAssistantMessage.timestamp`. Version 0.3.211 added it to the live stream in ISO-8601 format, matching what `SDKUserMessage` has.

**Priya:** Can I make that column required?

**Tom:** Only if you fill the gaps. Older emitters omit the field, and for those messages a consumer should fall back to the time it received them.

**Priya:** The last part is cost. Finance wants to check `costUSD` against the right rate table, and we use more than one provider.

**Tom:** Result messages have a `modelUsage` field with an entry per model. Version 0.3.218 added `canonicalModel` and `provider` to each entry so that downstream billing can look up the correct table for `costUSD`. Export both next to the amount.

**Priya:** Then 0.3.218 is our minimum, since it includes the type fix, the timestamps and the billing fields.